**What `budget_reached` asks of you**

`budget_reached`, seen as `stop_reason.type` on a `session.status_idle` event, reports that a Claude Managed Agents (beta) session's tracked list cost has reached the session's budget. Sending events won't resume it, and that includes `user.message`. Two actions do: changing the budget to a value above the list cost consumed so far, or removing the budget. The paused work then picks up automatically. Budget amounts are expressed in cents, which makes "500" a budget of $5.